**What's Google Docs cataloging in Claude, and who switches it on?**

Google Docs cataloging is a Claude Enterprise feature that Anthropic described on April 15, 2025, alongside Research and the Google Workspace integration. Enterprise plan administrators enable it, and they can do so for the entire organization. Its purpose is to improve the quality and accuracy of Claude's retrieval, that is, how well Claude finds the right information. With cataloging on, Claude uses a specialized index of the organization's documents, which lets it locate information even when that information is buried in a lengthy document or scattered across multiple files.